**Finding relevant text by closeness**

Relevance in a retrieval-augmented generation (RAG) search is treated as closeness between vectors. A user's question is first converted to an embedding, a vector representing its meaning in a high-dimensional space where the document chunks are already represented. The stored vectors nearest to the question's vector are the matches. The component that performs this lookup is the vector database, which in Claude Academy's course "Claude with Google Cloud's Vertex AI" is a custom Python class named `VectorIndex`.